**Q: My understanding is that Claude Code checks a plugin's standard folders before it looks at any paths I list in the manifest. Is that the order?**

Yes, the defaults come first. When Claude Code loads a plugin's components, it begins by scanning five standard locations:

- `./commands/`
- `./agents/`
- `./skills/`
- `./hooks/hooks.json`
- `./.mcp.json`

After that it scans the custom paths specified in the plugin's manifest, `.claude-plugin/plugin.json`. Those are the paths from the `commands` field, the paths from the `agents` field, and the files from the `hooks` and `mcpServers` fields. Components from both the default and the custom locations end up loading.